**Plugin monitors and `${user_config.*}`**

Monitor commands in a Claude Code plugin cannot safely reference `${user_config.*}` plugin options, since the substituted value would be handed to a shell. Claude Code v2.1.207 and later refuse to start such a monitor and report:

```text
Monitor "deploy-status" from plugin deploy-tools references ${user_config.*} in its command. The substituted value would be passed to a shell. Monitor commands cannot safely reference ${user_config.*}; have the monitor script read the value from a config file or prompt instead.
```

To fix it, delete the reference from the command and let the monitor script load the value from a config file.